Following a reorganization, a platform engineer at an insurance broker uses one wide-reaching key to remove duplicate projects from each regional office's Claude organization. One office's project refuses with a 403 `permission_error`:

```text
The project's organization has compliance settings under which only an API key created in that organization can delete this kind of project. Nothing was deleted.
```

The response's `error.details.error_code` is `organization_requires_own_api_key`. Claude's Compliance API can return it for `DELETE /v1/compliance/apps/projects/{project_id}` on a project in the new projects experience, and for deleting one of its files, where the message is worded differently. The organization's settings caused the refusal, so adding scopes would change nothing. Only a key created in the project's organization can perform this delete, and nothing was removed. The engineer resends the request with a Compliance Access Key that covers only that office's organization.